Not every RBAC Group in a Claude Enterprise organization accepts new members through the Claude API. If an identity provider provisioned the group, its membership is closed to modification via the API, and calling the Add RBAC Group Member endpoint is not a way to put a User into it. Groups of this kind carry the source type `"scim"`. The RBAC Groups API that holds this endpoint is limited to Claude Enterprise organizations.